**Q: My Claude Code mod already has a `command.run` hook for its command. Still getting `no answer came back`. How do I find the actual reason?**

Search for a `hook skipped` line that names `command.run`. Claude Code writes it when the hook throws, exceeds its time limit, or returns a result of the wrong shape, and the line gives the reason.

Where it appears depends on the session. An interactive session that hot-reloads a plugin directory, such as one started with `--plugin-dir`, shows it as a dim transcript line. Other interactive sessions put it in the debug log, which `claude --debug` turns on. A `claude -p` run with `--plugin-dir` prints it to stderr in the default text output format.

A mod test that runs the command also fails with the same reason.